**I've got a "verbosity penalty" scored out of 100 where small is good. What does its hillclimb metric definition need beyond `id` and `kind`?**

Two optional fields, since both defaults are wrong for it. In a `hillclimb/v2` `state.json`, `scale` is the upper bound of the raw score range. It defaults to 1 for `"binary"` metrics and 10 for `"float"` and `"judge"`, so any other bound, 5 or 100 for example, must be stated. `better` accepts `"higher"` or `"lower"`, defaults to `"higher"`, and drives how the eval report colours deltas.

```json
{ "id": "verbosity", "kind": "float", "scale": 100, "better": "lower" }
```

If you omit `better`, the delta colouring treats a rising penalty as the improvement.